The `done` flag tells the Claude Managed Agents (beta) TypeScript reference custom tool loop when to exit. It becomes true on `session.status_idle` only if the stop reason isn't `requires_action`, and three events reset it. The `calls` map of pending tool calls is emptied when the turn is done, terminated or deleted.

```typescript
case "session.status_idle":
  done = event.stop_reason.type !== "requires_action";
  if (done) calls.clear();
  break;
case "session.status_running":
case "user.message":
case "user.define_outcome":
  done = false;
  break;
case "session.status_terminated":
case "session.deleted":
  calls.clear();
  break;
```